The Claude for Government Web import got a new starting state in Claude for Government release 2026.12.04.1. That release changed new organizations to start with the import turned on, provided that their tenant already used it. One exception applied: the import did not start turned on when the tenant's members came from more than one organization in the web app. If members aren't offered the import, ask Anthropic to turn it on.